**Do only admins get to set up brand guidelines for Claude Desktop on 3P, or can I load my own?**

You can load your own. In Claude Desktop on third-party (3P), brand guidelines are supplied as a design system: a folder of a brand's colors, type, logos, and rules that Claude uses so designs and slide decks follow that brand. There are two routes for adding one. Admins can share a design system with their organization as a plugin, while individual users can add their own under Settings > Design systems. Both routes apply to Design and Slides, the features for making designs and slide decks with Claude.